Three separate paging loops clutter the connector that a property-management firm uses to copy Claude Enterprise roles, teams and team rosters into its intranet search index. One loop would do.

The Compliance API list endpoints for roles, groups and group members accept the same `limit` and `page` query parameters as the organization users endpoint. Their responses share one envelope too: a `data` array, `has_more` and `next_page`. When `has_more` is `true`, the client sends the `next_page` token back unchanged as `page`:

```bash
curl --fail-with-body -sS -G \
  "https://api.anthropic.com/v1/compliance/groups" \
  -H "x-api-key: $ANTHROPIC_COMPLIANCE_ACCESS_KEY" \
  -H "anthropic-version: 2026-10-21" \
  --data-urlencode "page=$NEXT_PAGE"
```

A single helper that takes a path can serve all three lists. It should not be reused for the Activity Feed, which pages with `before_id`/`after_id` cursors. The Compliance Access Key needs `read:compliance_org_data` for roles and groups, and `read:compliance_user_data` for members.